**Q:** We pass the agent ID as a string today, but I want our Claude Managed Agents sessions pinned to one particular version of the agent. How is that expressed in Go?

**A:** Replace `OfString` with the typed variant of `anthropic.BetaSessionNewParamsAgentUnion`, called `OfBetaManagedAgentsAgent`. It takes `anthropic.BetaManagedAgentsAgentParams`, which holds both the ID and the version:

```go
Agent: anthropic.BetaSessionNewParamsAgentUnion{
    OfBetaManagedAgentsAgent: &anthropic.BetaManagedAgentsAgentParams{
        ID:      agent.ID,
        Version: anthropic.Int(3), // the version you want
    },
},
```

Check which release of the Anthropic Go SDK you build against, because the field name differs. Go SDK 2.16.0 and earlier spell it `OfBetaManagedAgentsAgents`, with a trailing "s", so on those releases use the plural name in the snippet above. This value goes in the `Agent` field of `anthropic.BetaSessionNewParams` for `client.Beta.Sessions.New`.